**Mixing server and client tools on Claude Opus 5.6**

*My tool loop was written on the belief that a response uses either server tools or my own client tools, never both. It's held up on Opus 5.5. Any risk with 5.6?*

Yes, that belief is more likely to fail now. Claude Opus 5.6 calls server tools and client tools in the same response more often than Claude Opus 5.5 does. The change is one of frequency, so a gap in your loop that seldom showed on Claude Opus 5.5 may be hit more often.

If your application uses both kinds, check the tool loop, meaning the code that reads tool calls from a response and continues the conversation. Test it with a response containing both types of call.